An annual fund director at an independent school is about to ask Claude for "everything John Doe has given" and wonders how to word it so the answer is useful for a renewal call. She is using the Blackbaud connector in Claude, which reads gift records from Raiser's Edge NXT. Gift history requests to this connector should name a time period, so her draft needs one added. A better version is:

"What are the details of John Doe's donations over the past year? Include amounts, dates, and campaigns."

Gift history analysis works well with timeframes of 1–3 years. If a single year tells her too little about the trend, she can widen the request to two or three years and stay within that range.